A moving company's developer wants to let crew leads upload anything in the "fleet planning" conversation. She copies that conversation's identifier into an allowlist and approves each upload that presents it.

That rule has no footing in Inference hooks, a Claude Enterprise-only feature. With file checks (beta, and active only when **Check files** is on), her AI security server gets a file frame for each covered upload. Its `session_id` is simply the conversation identifier the app sent, or `null` where there is no session. It doesn't prove that the conversation exists, and it doesn't prove that the conversation belongs to the member uploading, so no rule should be based on it.

The frame offers other material for a verdict, including the `file` object and `actor.groups`, which names the member's groups. A null or absent `groups` means unknown and needs a default policy.